`tool_use_id` keeps the wait call and the slow call apart in async tools on the Messages API (Claude Opus 4.8 and newer models). Each call receives its own `tool_result` block. In this example `toolu_02` is the call to `wait`, the tool for pausing until a result arrives, and `toolu_01` is the call to `run_tests`:

```json
{ "type": "tool_result", "tool_use_id": "toolu_02", "content": "A result arrived." }
```

```json
{ "type": "tool_result", "tool_use_id": "toolu_01", "content": "227 passed, 1 failed: test_login" }
```

The wait call gets only a short notice, and the test outcome goes to the call that started the tests.